Activating federation and configuring it completely are separate matters in the Anthropic SDK. The direct environment-variable path of Workload Identity Federation on Claude Platform switches on from the rule ID, the organization ID and the identity token alone. A rule enabled for several workspaces, or for every workspace, nevertheless requires the workload to name one, and that is the job of `ANTHROPIC_WORKSPACE_ID`. Naming the service account is never required. A deployment that chooses to do so sets `ANTHROPIC_SERVICE_ACCOUNT_ID` to the `svac_...` ID of the account that the rule targets, and no other ID is valid there.